Login commands should run outside Claude Code's Bash sandbox. The sandbox hides certain folders by default, among them the places where tools such as `aws`, `gcloud`, `az`, and `vault` keep saved credentials. On Linux and WSL2, a file that a sandboxed command writes into one of these hidden folders can be discarded, and no error reports the loss.